**Well, this is annoying. My project had a new `objects` folder full of assets, Claude Code ran a sandboxed command, and now there's a folder with "quarantine" in its name. I assume my files were wiped?**

They weren't. After a command run under Bash sandboxing ends, Claude Code can rename a new `objects` or `refs` folder that has contents to `<name>.claude-sandbox-quarantine-<hex>`, and the contents stay intact. To restore the folder:

1. Close Claude Code sessions in the parent folder.
2. Move the `HEAD` file or symlink out of the parent folder.
3. Rename the quarantined folder to `<name>`, which in your case is `objects`.

Entries named `HEAD`, `objects`, and `refs` can make a folder look like a bare git repository.